**`redirectPort` and `redirectHost` in `inferenceGatewayOidc`**

`redirectPort` is an integer that fixes the loopback port for the sign-in redirect in Claude Desktop on third-party (3P). Unset, the app uses a free port each time, which suits Entra ID. Set it for a provider that requires an exact port match, such as Okta, and register `http://127.0.0.1:<port>/callback` there. `redirectHost` is `127.0.0.1` or `localhost`. Use `localhost` only if the registered redirect URI specifies it, registering `http://localhost:<port>/callback`. The parent object is deprecated but keeps working.